**Q: Got `stop_reason: "refusal"` back from Claude Fable 5. Where does that come from?**

Claude Fable 5 (`claude-fable-5`) runs safety classifiers, which are checks that can decline a request. When a classifier declines one, the Messages API reports it by returning `stop_reason: "refusal"`.

The classifiers work at two points: on the request itself, and while the response is being generated. A refusal can therefore come before Claude Fable 5 has produced any output, or after generation has begun. Check `stop_reason` on each Claude Fable 5 response so that your code doesn't treat a declined request as a completed answer. A request refused before any output is generated isn't billed.